On his first AI project, a freelance developer named Tomás is building a helper for a property management office and wonders whether to begin with one assistant or a team of them. Anthropic's article "Building multi-agent systems: When and how to use them" draws the distinction. A single-agent system runs one LLM in one context window with all the tools. A multi-agent system splits the work across several agents with separate contexts, which adds capacity but costs more tokens and coordination. Anthropic makes the case for starting with the single agent, because a well-designed single agent with appropriate tools can accomplish far more than many developers expect. For Tomás, the first build is therefore one model, one context window and the tools the office's tasks call for, with splitting left as a later decision.